# Briefing: turning meetings into tasks with the productivity plugin

**Subject.** The task-management skill of the productivity plugin (repository anthropics/knowledge-work-plugins) covers tasks that surface while Claude summarizes a meeting or conversation. The skill carries the setting `user-invocable: false`, and its description directs Claude to reference it when a user asks about their tasks, wants to add or complete them, or needs help tracking commitments.

**What to extract.** During such a summary, the skill tells Claude to offer to add three kinds of item to the task file, `TASKS.md`:

- commitments the user made, for example "I'll send that over"
- action items assigned to the user
- follow-ups that were mentioned

**The confirmation rule.** The instruction reads: "Ask before adding - don't auto-add without confirmation." Extracted items are proposed to the user first and are not written to the file on Claude's own initiative.

**How tasks are written.** Open tasks in `TASKS.md` follow the pattern `- [ ] **Task title** - context, for whom, due date`, with sub-bullets holding further detail. A finished task appears as `- [x] ~~Task~~ (date)`.

**Conventions that apply.**

- The task title is bold so that the list is easy to scan.
- A commitment to someone includes "for [person]".
- A deadline includes "due [date]".
- An item that is waiting includes "since [date]".
- Additional context goes in sub-bullets.

A spoken promise such as "I'll send that over" is a commitment to someone, so once the user confirms it, its line would name the recipient with "for [person]".